Releasing a Slack channel from Terraform without deleting it from Claude Tag takes a short piece of HCL that says two things: which resource to stop managing, and that it must not be destroyed. The first is the old resource's address, given in `from`. The second is `destroy = false`, written inside `lifecycle`. Both go in a `removed` block, which takes the place of the channel's resource block in a configuration for Anthropic's Terraform provider:

```hcl
removed {
  from = anthropic_beta_claude_tag_slack_channel.incidents

  lifecycle {
    destroy = false
  }
}
```

Only Claude Enterprise organizations can use the beta Claude Tag API behind this resource.